**Our prototype uploads PDFs to Claude and reuses them by ID. The production account is on Amazon Bedrock. Same code, different endpoint, right?**

Not for that feature. Reusing an upload by ID is the job of the Claude Files API: you upload a file once, receive an identifier, and pass it as `file_id` in Messages API content blocks. The Files API is not available on Amazon Bedrock, and it is not available on Google Vertex AI either. An application that reaches Claude through one of those two platforms can't upload files with it or reference them by `file_id`. Any part of your prototype that calls `client.files.upload()` in the Python SDK, or that sends a source of `{"type": "file", "file_id": ...}`, depends on the Files API and won't carry over to Bedrock.